Claude's setup in a bookshop chain's Slack channel for stock orders no longer matches what the team remembers choosing. The developer has started scrolling through old chat messages, hoping that someone announced an edit.

Two lookups replace the scrolling, and each answers a different question. To learn where a Claude Tag setting comes from, read what applies in that channel with the Claude Tag API, which shows each setting along with its origin. To learn which settings a change touched, check the Claude Tag Activity Feed events.

The Claude Tag API is in beta and available to Claude Enterprise organizations only. Requests carry an Enterprise Admin API key in the `x-api-key` header, plus this header:

```text
anthropic-beta: experimental-claude-tag-2026-10-21
```